The `description` field of an Agent Skill, which agents load at startup to decide when the skill is relevant, should be concise. A few sentences to a short paragraph is usually right. That is long enough to cover the skill's scope and short enough not to bloat the agent's context across many skills. There is also a ceiling: the Agent Skills specification enforces a hard limit of 1024 characters on the description.